The Google Workspace integration for Claude, announced by Anthropic on April 15, 2025, added Gmail and Calendar to the Google Docs integration that Claude already had. Once a user connects Google Workspace, Claude can securely search emails, review documents and see calendar commitments. Anthropic says this removes the need to upload files manually or to provide context about work and schedule again and again.